Private feeds, code generation, shared props and pinned SDKs stay hidden when only a single file is compiled. For that reason the code-modernization plugin for Claude Code tests a toolchain in two levels. Compiling one representative file for syntax (`gcc -fsyntax-only`, `javac`, or `cobc -fsyntax-only` for GnuCOBOL) comes first and exposes problems with dialect flags, fixed versus free format, and absent includes or copybooks. Where the stack has a build system, Claude goes on to restore and build an entire small project as CI would. Together the levels form Check 3b of the `modernize-preflight` command.